"Price 250 of PN-4402-A", said in conversation, is enough to start a cost buildup. The user has given a part and a quantity; the remaining fields stay null and go on the missing register. Stopping because no intake form exists would hand back nothing, while a buildup with a labelled weaker basis is what the estimator asked for. Claude is therefore instructed to use the best price basis on hand, the third-ranked standard cost if that is all there is, and mark it so. The rule belongs to `quote-build` in Anthropic's Claude for Manufacturing plugin.